Delegated access to smart reports in Claude Enterprise comes with no notification: people who are given access aren't told about it by Claude. A delegate, meaning someone allowed to run reports on assigned groups, departments, or cost centers, gets to the reports by clicking their name in the lower left corner in Claude and then going to Analytics > Smart reports.